A veterinary clinic chain lets its staff look up appointments through Claude, and everything passes through one server. Each time the administrator edits a setting, lookups stall for a while, and the front desk notices.

The clinic runs an MCP tunnel for Claude Enterprise on a single Docker Compose host, and the stall is expected with the standard deploy. In that method, the host takes no new requests until the open calls end and the new tunnel client (the `tunnel-client` container) connects.

The no-gap method keeps the host serving. The administrator starts a second Compose project from the same deployment directory and stops the first project only afterward. The old containers keep working while the new proxy and tunnel client start and get checked. The method has four conditions, covering the tunnel client limit, the contents of `docker-compose.yaml`, and which Docker network the MCP servers use.